To let sandboxed commands keep using saved SSH and cloud logins, which Claude Desktop 18.57950.2 and later can hide in Code sessions, edit the Claude Code managed settings on the machine that runs the session, whether device or SSH host. Begin by setting `parentSettingsBehavior` to `"merge"`, then pick one option. Naming paths like `~/.ssh` in `sandbox.filesystem.allowRead` is one. The other exposes Claude Code's sign-in file `~/.claude/.credentials.json` too, and has no effect while `blockReadsOutsideWorkingDirectories` is on: giving the value `"none"` to `sandbox.credentials.preset`.